Conversations in a pharmacology study aid are usually handled by Claude Opus 5.5, but other models step in twice: another vendor's model answers during an experiment, and a fallback model answers after a refusal. The developer clears all stored reasoning whenever either happens.

Neither case calls for that. On the Claude API, a turn from another provider's model is appended at the end of the history as `text` and `tool_use` content, and Claude's earlier thinking blocks, the reasoning resent each turn, stay valid.

After a refusal, none of the permitted fallback models can read the refusing model's thinking, so the fallback answers without it. Once the conversation is back on the requested model, that model reads both models' thinking. Keep sending the whole conversation, and note that a turn holding a `fallback` block has its own rule about which blocks to leave out.